Sofia's team built an internal inventory tool protected by Microsoft Entra ID and rolled it out in Claude Desktop as a managed MCP server. When warehouse managers try to sign in, the browser shows error `AADSTS9010010`. The same code can also appear in `main.log` on the device.

The cause is the OAuth `resource` parameter. Claude Desktop fills it with the URL that the MCP server publishes about itself, and Microsoft Entra ID rejects a `resource` that isn't an Application ID URI of the API whose scopes are requested.

Sofia has two ways to fix it. She can register the server's published URL as an Application ID URI in Microsoft Entra ID, so that Entra accepts the value Claude Desktop sends. Alternatively, she can set **Omit resource parameter** to **On** for the managed server.